**A file read that returned no contents**

While debugging an agent pinned to an older release, Bram found a log entry where a file was opened but nothing came back except its path. The file was the project's CLAUDE.md, and no earlier read of it appeared in the log.

Before Claude Code v2.1.317, the `Read` tool in the Claude Agent SDK for Python returned type `"file_unchanged"` when a file had not changed since Claude last read it in that session. The content was not repeated, and `file` held only `filePath`. A `source` key with the value `"seeded"` was present when the earlier copy came from a CLAUDE.md or memory file loaded at startup instead of from a Read call, which explains Bram's entry.

```python
{
    "type": "file_unchanged",
    "file": {"filePath": "/home/bram/project/CLAUDE.md"},
    "source": "seeded",
}
```

Handlers that still run against versions before v2.1.317 need a branch for this type.